**I just took a host out of `sshHostAllowlist`. Are the Claude Desktop sessions on it cut off immediately?**

Don't count on it. The `sshHostAllowlist` key in Claude Code's managed settings lists the hosts that Claude Desktop may connect to over SSH. After you remove a machine, Desktop v3.6556.0 or later attempts to end the user's sessions there, but only if it is still connected to that machine at the moment it reads the updated list. Reading a change can take Desktop half an hour or longer.

For sessions that survive, end the leftover processes on the machine. On Linux or macOS, log in as that user and list them with `pgrep -fl "$HOME/.claude/remote/"`, then end Claude Code processes before the `server` helper.